**`CLAUDE_CODE_EXPERIMENTAL_AGENT_TEAMS`**

`CLAUDE_CODE_EXPERIMENTAL_AGENT_TEAMS` is the environment variable that enables agent teams in Claude Code. Set it to `1` to turn the feature on. Agent teams are experimental, and Claude Code leaves them disabled by default. A value exported in the shell, as shown here, lasts for that terminal session.

```bash
export CLAUDE_CODE_EXPERIMENTAL_AGENT_TEAMS=1
claude
```